A podcast production agent in Go pulls long episode transcripts through a tool, and old transcripts crowd the conversation with Claude. The developer wants them cleared and needs a filled-in configuration to start from rather than a list of type names.

Context editing on the Claude API, in beta, includes an edit for clearing old tool results. In the Anthropic Go SDK it needs the beta `anthropic.AnthropicBetaContextManagement2025_06_27` on `anthropic.BetaMessageNewParams`, sent through `client.Beta.Messages.New`.

```go
ContextManagement: anthropic.BetaContextManagementConfigParam{
    Edits: []anthropic.BetaContextManagementConfigEditUnionParam{
        {OfClearToolUses20250919: &anthropic.BetaClearToolUses20250919EditParam{
            Trigger:      anthropic.BetaClearToolUses20250919EditTriggerUnionParam{OfInputTokens: &anthropic.BetaInputTokensTriggerParam{Value: 30000}},
            Keep:         anthropic.BetaToolUsesKeepParam{Value: 3},
            ClearAtLeast: anthropic.BetaInputTokensClearAtLeastParam{Value: 5000},
        }},
    },
},
```

These example numbers set an input-token trigger of 30000, a tool-uses keep value of 3 and an input-token clear-at-least value of 5000. `Trigger` is a union and takes its value through `OfInputTokens`, while `Keep` and `ClearAtLeast` are plain structs.